**Trimmed set and full set in a Claude eval**

The trimmed set is the top K most discriminating cases of a Claude eval, and the full set is every case. The iteration loop runs on the trimmed set each round. The full set runs once on the baseline and once on the winner at the end, to confirm the result. The two sets are different populations, so their scores must not be mixed in one comparison.